If the cloud provider is the party invoicing you for Claude, the platform is partner-operated, and two products fit that description: Amazon Bedrock and Claude Models on Google Cloud (Google managed). If the charges are instead billed through a marketplace, Anthropic operates the platform. That second arrangement covers three products: Claude Platform on AWS, Claude Models on Google Cloud (Anthropic managed), and Claude in Microsoft Foundry.